One AWS account at a music-lesson platform holds several encryption keys for unrelated systems. Before adding roles for an outside service, the account owner asks whether those roles could reach the other keys.

In the Amazon S3 setup for customer-owned storage, which Enterprise Frontier Safeguards (beta) uses to keep a workspace's Sealed Safety Data in a bucket in your own cloud account, each role's KMS permissions apply only to the KMS key that the setup file creates for that bucket.

A second limit covers how the key is used. `kms:GenerateDataKey` and `kms:Decrypt` carry the `kms:ViaService` condition for Amazon S3 in the bucket's region. A role can encrypt and decrypt with the key only through Amazon S3 and can't do so by calling AWS KMS itself. The owner can confirm both limits in the setup file, which shows each role's full policy.